**Q: My Managed Agents session has several threads going. Which events tell me what state each thread is in?**

Four event types in the beta Managed Agents session events report thread status:

- `session.thread_status_running`: the thread began executing.
- `session.thread_status_idle`: the thread yielded and is awaiting input.
- `session.thread_status_terminated`: the thread terminated and will accept no further input.
- `session.thread_status_rescheduled`: the thread hit a transient error and is retrying automatically.

All four carry `agent_name` and `session_thread_id`, the thread's public ID beginning with `sthr_`. Group events by `session_thread_id` to track each thread separately. You can request just these types from List Events (`GET /v1/sessions/{session_id}/events`) by listing them in the `types[]` query parameter.